**Worked example: a whiteboard and a project for a design team**

A developer wants to create a whiteboard for a design team, place it in a new project and share the project with teammates through the Zoom Whiteboard API. The endpoints come from the Whiteboard reference in the Zoom plugin, a partner-built Claude plugin in Anthropic's knowledge-work-plugins repository.

```
POST /whiteboards
POST /whiteboards/projects
POST /whiteboards/projects/{projectId}/whiteboards
POST /whiteboards/projects/{projectId}/collaborators
```

The first call, `newWhiteboardCreate`, creates the whiteboard. It belongs to the Document tag, along with `GET /whiteboards` (`ListWhiteboards`), which lists all whiteboards. The second call creates the project. The third, `Movewhiteboardstoproject`, moves whiteboards to that project, and the fourth shares the project to new users.

To inspect the result, the developer calls `GET /whiteboards/{whiteboardId}` (`GetAWhiteboard`) for the whiteboard and `GET /whiteboards/projects/{projectId}` for the project. `GET /whiteboards/projects` lists all projects, and `GET /whiteboards/projects/{projectId}/subprojects` lists subprojects. A `GET` on the plural `collaborators` path lists the project's collaborators, and a `PATCH` there updates them.

Later edits to basic information use `PUT /whiteboards/{whiteboardId}` (`UpdateAWhiteboardMetadata`) for the whiteboard and `PATCH /whiteboards/projects/{projectId}` for the project.

When the work ends, four separate `DELETE` operations are available:

```
DELETE /whiteboards/projects/{projectId}/collaborators/{collaboratorId}
DELETE /whiteboards/projects/{projectId}/whiteboards
DELETE /whiteboards/projects/{projectId}
DELETE /whiteboards/{whiteboardId}
```

In order, they remove a collaborator from the project, remove whiteboards from the project (`Removewhiteboardsfromaproject`), delete the project and delete the whiteboard (`DeleteAWhiteboard`). Every path here that starts with `/whiteboards/projects` falls under Project, which has 12 operations and is the API's largest tag.